**My handler answers every truncated tool call with an `INVALID_JSON` error result. Should strict tools go through the same path?**

Not when the call's block stays open. The usual pattern for fine-grained tool streaming on the Claude API is to return unparseable input as `{"INVALID_JSON": "..."}`, serialized into a `tool_result` with `is_error` set to `true`. A strict tool call whose block remains open, with its input cut short, is excluded from that pattern. Leave that call out of your next request: don't send the open block back and don't answer it with the error wrapper. For strict tools, run the tool only when the stop reason is `tool_use`, even with `eager_input_streaming` on.